**Is there anything I should flag explicitly in a pull request to the Anthropic Python SDK, beyond describing the change?**

Yes, three kinds of thing. The CLAUDE.md of anthropic-sdk-python says pull requests should call out:

- **Behaviour changes**, where the SDK acts differently than it did before.
- **Wire-level changes**, where what passes over HTTP is different, such as the request or its headers.
- **Cross-SDK divergence**, where the Anthropic SDK for Python differs from the other SDKs.

These call-outs come in addition to what the guide requires of every description: what was wrong with a before-and-after example, what changed, and how the author knows it works. For behaviour changes, the guide also tells contributors to port them to the other SDKs and link the sibling PRs.